Retries in Inference hooks (limited to Claude Enterprise organizations) are narrow. If Anthropic's attempt to connect to your AI security server fails, it waits 100ms and tries exactly one more time. No other failure triggers a retry. The second attempt draws on the same timeout budget as the first and repeats both the `webhook-id` header, the delivery's unique identifier, and the signature. An exchange in which your server has already responded is never sent again.